The operations lead at a hotel chain has a list of requests about Claude in Slack. Claude should query the reservations service, which takes an API key. That key changes on a schedule set by a secrets manager. She also wants to see which keys Claude can use and to cut one off when a vendor contract ends.

All four requests match Claude Tag Bundle credentials, which are credentials for outside services held in a Bundle. They are managed through the Claude Tag API (beta, Claude Enterprise organizations only). Use them when you:

- want Claude to call a service that takes an API key, a password, or a private key
- rotate secrets from a pipeline or a secrets manager
- must audit which credentials a Bundle holds
- need Claude to stop using a credential

Her team adds the reservations key, rotates it from the secrets manager, and lists the Bundle's credentials for review.